**Replacing my fallback array with "default"**

*Simplifying a `claude-fable-5-2` request: can I change `fallbacks` to the string "default" and leave my June beta header alone?*

The header has to change with it. The beta `fallbacks` parameter of the Claude API, which re-runs a declined request on another model, comes in two forms with separate `anthropic-beta` requirements:

- The scalar form, `"fallbacks": "default"`, needs `server-side-fallback-2026-07-01`.
- The array form, such as `"fallbacks": [{"model": "claude-opus-4-8"}]`, takes `server-side-fallback-2026-06-01` or `server-side-fallback-2026-07-01`.

Your June value covers only the array, so move to the July one. Copy the date exactly, because any other `server-side-fallback-*` value returns a 400.